**Which folder should the server get?**

Amara is a novelist who wants an assistant to read her manuscript drafts through a filesystem-oriented Model Context Protocol (MCP) server on her laptop. The setup asks for a directory, and her home folder looks like the easy answer.

A local MCP server should be granted the narrowest root that works, and never the home directory. Amara chooses the specific project directory holding this book and passes it explicitly through the server's configuration or tool parameters. Because the server's job is only to read documents, she mounts or grants that directory read-only. The same applies to a server that reads code.

A single project directory, read-only, is also the default when unsure. The configured limit is respected by a well-behaved server, but enforcing it against a malicious one takes a sandbox or container.